**Q: I've written protocols for years in my own format. What does the template in Anthropic's clinical-trial-protocol skill claim I'd gain by following it?**

The preface of FDA-Clinical-Protocol-Template.md, in the anthropics/healthcare repository, lists three benefits for investigators. Using the template, it says, helps them think through the scientific basis of their assumptions, minimize uncertainty in how outcomes are interpreted, and prevent loss of data.

A fourth benefit concerns the people who read the protocol afterwards. According to the same preface, a common protocol structure and organization will facilitate review by oversight entities. That last point speaks most directly to your situation, since the claimed advantage comes from protocols sharing one layout instead of each author using a separate one.